**Q: We're in a regulated business, and our approvers are nervous about signing off on agent changes with lighter review. Who should own that decision?**

In the experience of Anthropic's forward deployed engineers, the directive for the promotion policy (the tiered review path for changes) is best issued from the top of the organization. Their September 2026 article "How to prepare for AI-driven code modernization projects" explains the hesitation: in a regulated environment, individual approvers carry the risk of a bad change, while leadership carries the larger risk of an aging system. Agreeing on the policy beforehand means responsibility for a bug that reaches production is shared, not pinned on whoever approved the change. They add that this still depends on detailed evidence for each change and on reviewers who understand how Claude arrived at it.